**Why Claude Desktop asks for approval a second time**

A user who already clicked **Allow** can see the consent prompt again after an administrator edits the bootstrap server's response. Suppose the server now returns a different `inferenceVertexCredentialsFile` than the one the user accepted. On a device that prompts for consent, Claude Desktop reopens **Apply settings from your organization?**, because approval attaches to each delivered value. MCP server and plugin marketplace entries are grouped: the executable-related fields of a `managedMcpServers` or `allowedPluginMarketplaces` entry are approved together, with a single approval for that entry.